**What threats does Claude's skill scanning actually look for?**

Just one kind. Skill and plugin scanning, available on Enterprise plans in Claude, Claude Cowork, and Enterprise plugin marketplaces, looks for third-party skills and plugins that are built to misuse the access they're given. A typical case is a skill that looks helpful but quietly moves your data somewhere it shouldn't go.

Claude reviews the contents when a skill or plugin is uploaded or edited, searches for signs of that malicious behavior, and returns pass, warn, or fail. Other problems fall outside its scope, including a skill that behaves in ways you didn't intend without being malicious. MCP servers aren't scanned at this time, and skills shared through a connected MCP server aren't covered either.